Picture an agent on the Claude API that has been doing everything through shell commands. Its developer now wants a confirmation step before messages go out and wants searches to run side by side. Those needs mark the point where an action should get its own tool with typed arguments, and so do custom rendering and auditing. Actions with no such need can stay in the shell. The resulting pattern is to start with a bash tool for breadth and promote actions to dedicated tools as needs appear.